**How to prepare for collecting Security posture events from the Activity Feed**

Security posture events are the activities that the Compliance API Activity Feed records about attestations, the statements people make on the claude.ai Security posture page about how their organization stands on a recommended security control. Work through these steps before you send them to a security information and event management (SIEM) system.

1. **Confirm eligibility for each organization.** Events are recorded for an organization on Claude Enterprise when Security posture is available to it and the Compliance API is enabled on its parent organization. The Security posture results endpoint depends on the same three conditions.
2. **Drop ineligible organizations from the plan.** A Claude Console organization, or one on another plan, produces no Security posture activities, and the results endpoint returns 404 for it.
3. **Use a Compliance Access Key with a matching scope.** The feed accepts `read:compliance_activities` or `read:org_audit`.
4. **Know what will arrive.** An activity caused by a person contains that person's user ID and their email address as it was then, plus the IP address and user agent of the request. Any key that covers the organization and has one of those two scopes can read these values, including after the person has left or their account is gone.
5. **Notify the attesters first.** The values are personal data, and the copies in your SIEM will still exist after the person's membership ends. Tell the people who attest before the first collection runs.